Claude Cowork is the surface Anthropic's deployment guide recommends when the output is a deliverable rather than an answer: research, analysis, or a finished document, deck or spreadsheet built from many sources. It brings folder access, enterprise connectors, the browser, skills, scheduled tasks and plugins. The guide's examples are turning a folder of customer interview transcripts into a themed findings doc, building a competitive landscape from a dozen vendor sites, and a scheduled Friday-morning revenue report that pulls metrics from connected tools and drops a formatted brief into a shared folder.